Ben, a support engineer, often pastes customer bug reports from web pages straight into Claude Code. He once found characters in such text that did not show on screen, and since then he has run every paste through a small cleanup script.

Claude Code handles one class of these characters itself. Version 2.1.277 (September 18, 2026) improved prompt handling so that invisible Unicode formatting and tag characters in a prompt are removed. The cleaned prompt is then shown for review before it is sent, which gives Ben a chance to read what will go out.

The change named those two kinds of character, formatting and tag, so any other tidying his script performs is still his to do. He can run `claude --version` to verify that he has 2.1.277 or later.